A phishing-simulation vendor on Claude Platform on AWS has a Python API, a TypeScript admin panel, a Go worker and support staff who use the command line. Each group is hunting for the method that produces a Verification Portal link for a customer, and they are looking outside the beta namespace.

On Claude Platform on AWS, the call that creates an enrollment link for a user profile sits in the beta namespace of the SDKs and the CLI:

- Python: `client.beta.user_profiles.create_enrollment_url()`
- TypeScript: `client.beta.userProfiles.createEnrollmentURL()`
- Go: `client.Beta.UserProfiles.NewEnrollmentURL()`
- CLI: `ant beta:user-profiles create-enrollment-url`

All of these correspond to `POST /v1/user_profiles/{id}/enrollment_url`, the endpoint that requires the `anthropic-beta: user-profiles-2026-08-18` header and takes no body. The response gives the `url` that the end customer opens to link the profile to its Anthropic organization, plus `expires_at`.